An apartment-hunting agent has a status strip that used to read "comparing commute times now" while it ran searches. Since the move from Claude Opus 5 to Claude Fable 5.2, the strip stays blank until the final answer.

The strip displays `text` blocks, which is how Claude Opus 5 and Claude Opus 4.8 return what the model writes between tool calls. Claude Fable 5.2 returns that narration as progress-update `thinking` blocks, at most one before each tool call.

Restoring the strip starts with `thinking.display`. The value `"updates"`, which is in beta, delivers the progress updates as text and keeps the reasoning hidden. The value `"summarized"` delivers both. With either one set, the interface renders the non-empty `thinking` blocks that appear between `tool_use` blocks and shows nothing for the empty ones.